Adding a large language model to a Zoom Team Chat bot is the need that one entry of the sample selection guide in the Zoom plugin for Claude addresses. Developers who require conversational AI, plan to connect an LLM, or simply wish to study how such an integration is patterned are directed to Zoom's zoom-chatbot-claude-sample, found at https://github.com/zoom/zoom-chatbot-claude-sample.